Multi-agent work in the Claude Desktop Code tab has two options: dynamic workflows, which operate inside one session, and Claude messaging and managing your other sessions directly. One arrangement requires the Claude Code CLI instead, namely a shared task list from which Claude hands out tasks to teammates while acting as team lead. That feature, absent from Desktop, is agent teams.